**I normally write `client.messages.create(...)` in Python. Is that the right method for automatic compaction with Claude Opus 5.6?**

Use the beta namespace instead. Threshold compaction is a beta feature, so in the Python SDK the call is `client.beta.messages.create`, with the beta name in `betas` and the edit in `context_management`:

```python
client = anthropic.Anthropic()
messages = [{"role": "user", "content": "Help me plan a database migration"}]

response = client.beta.messages.create(
    betas=["compact-2026-01-12"],
    model="claude-opus-5-6",
    max_tokens=16000,
    messages=messages,
    context_management={"edits": [{"type": "compact_20260112"}]},
)
```

This compacts at the default of 150,000 input tokens. The `max_tokens` value is deliberate: it also caps the summary, and Claude Opus 5.6 writes long summaries, so 16,000 is the minimum to use on that model. Append `response.content` to `messages` afterwards so that any summary carries forward.